The support engineering team at Daniel's company tags Claude in their channels all day, and he wants usage numbers for that activity. He is about to paste his whole monitoring setup, including the collector's bearer token, into the place where the team's cloud workspace is configured.

The place is right, but the token must stay out. Claude Tag channel sessions are Claude Code cloud sessions. Adding `CLAUDE_CODE_ENABLE_TELEMETRY` and the `OTEL_*` variables to an Anthropic-hosted cloud environment's environment variables configures OpenTelemetry export only for sessions running in that environment, and this is the route that reaches Claude Tag sessions.

Anyone who uses the environment can read its variables, so a credential such as a collector token in `OTEL_EXPORTER_OTLP_HEADERS` shouldn't be put there. A collector that requires a credential calls for configuring the whole export through server-managed settings, a route that doesn't configure Claude Tag sessions.